**Correcting a figure in the middle of a conversation**

Halfway through planning a wedding menu, a caterer's client raises the guest count from 80 to 95. The developer of the quoting assistant handles this by finding the original message and overwriting the number.

For a Claude API agent that uses thinking, such as a Python tool loop on `claude-opus-5-6` with adaptive thinking, the `messages` history should only grow. Preserved thinking ties each thinking block, the content block with Claude's reasoning, to what came before it, so earlier entries must stay unedited. The correction belongs at the end as a new user message:

```python
messages.append({"role": "user", "content": "The guest count is now 95. Update the quote."})
```

The thinking blocks themselves must also go back unchanged. If a tool loop edits or rebuilds them, the API returns a 400 error.